**Turning a text-only Claude call into an image call**

A text-only turn can be as small as `{"role": "user", "content": "Hello, Claude"}`. Adding a picture means replacing that string with two typed blocks: one for the image, with its `source`, and one for the words. In the Python SDK call below, the image block precedes the question, and `image_data` is a base64-encoded JPEG. The Messages API field that changes from a string to a list is `content`.

```python
import anthropic

message = anthropic.Anthropic().messages.create(
    model="claude-opus-5-6",
    max_tokens=1024,
    messages=[
        {
            "role": "user",
            "content": [
                {
                    "type": "image",
                    "source": {
                        "type": "base64",
                        "media_type": "image/jpeg",
                        "data": image_data,
                    },
                },
                {"type": "text", "text": "What is in the above image?"},
            ],
        }
    ],
)
```